**Thread streaming in Claude Managed Agents works from my laptop, but the identical URL returns 404 through our outbound proxy. How can the same path be missing?**

Check whether the proxy forwards the managed-agents beta header. The thread endpoints are beta-gated, which means that they don't exist for a request lacking that header, and the response is a 404. Streaming a single thread of a session takes two things together, the header and this path:

```
GET /v1/sessions/{sid}/threads/{tid}/stream
```

Here `{sid}` is the session ID and `{tid}` is the thread ID. Compare the headers that leave the proxy with the ones your laptop sends. If the beta header is arriving intact, the other causes of a 404 on a stream URL are a wrong path or a wrong ID.